**Decision guide: Tunnel OAuth configuration or split metadata in Claude Enterprise**

You face this choice when OAuth sign-in fails for an MCP server behind an MCP tunnel. Claude's default behavior is to read endpoint URLs from the authorization server's metadata and from `/.well-known/oauth-protected-resource` on the MCP server. That breaks when a private authorization server advertises internal hostnames, as most do, or when a public one has a source-IP allowlist that shuts out Anthropic's outbound IP addresses.

The two methods differ in where the working URLs live. With Tunnel OAuth configuration, a connector setting holds them and both metadata documents stay untouched. With split metadata, the documents themselves change, listing one hostname for browsers and a tunnel hostname, which only Claude can connect to, for Claude.

Ask four questions:

1. Do clients on your own network read either metadata document to sign in?
2. Are you unable to edit both documents?
3. Would you rather keep tunnel hostnames out of them?
4. Does your authorization server add its own issuer to the redirect after sign-in, as Keycloak does?

A single yes points to Tunnel OAuth configuration. Four answers of no mean that split metadata fits.

| Method | What it costs |
| --- | --- |
| Tunnel OAuth configuration | A new connector is required, so connected members have to connect again. |
| Split metadata | The `issuer` changes for each application that validates it, and connected members might need to connect again. |

The reconnection cost is not equal. It is certain with Tunnel OAuth configuration, because the connector is new, and only possible with split metadata. Split metadata, however, reaches beyond Claude: a team choosing it has to account for every application that validates the `issuer`.